**Which Claude models are billed at $1.50 in and $7.50 out for batches?**

Three Sonnet models carry that Message Batches API rate of $1.50 / MTok input and $7.50 / MTok output, with MTok meaning million tokens:

- Claude Sonnet 4.6, which has no retirement label.
- Claude Sonnet 4.5, which is retired, except on Amazon Bedrock (bedrock-runtime).
- Claude Sonnet 4, which is retired, except on Claude Models on Google Cloud (Google managed).

The two retired models have different exceptions, so keep them straight: Amazon Bedrock (bedrock-runtime) goes with Sonnet 4.5, and the Google-managed Google Cloud offering goes with Sonnet 4. For comparison, Claude Sonnet 5, Sonnet 5.5 and Sonnet 5.6 have a lower batch rate of $1 / MTok input and $5 / MTok output.